Approving `org:billing_attribution` and nothing else leaves a customer without any token of their own. That scope is deprecated in Linked billing, the Claude Platform OAuth beta through which customers pay for your product's Claude usage from their own Claude organization. The code exchange that follows such an approval still responds with an `access_token`, which can be misleading. The value is not the customer's own access token, so don't use it as one. Bill the customer as the app's operator service account, the identity that your back end authenticates as.